# How to decide when an MCP client re-fetches before the TTL runs out

In Model Context Protocol (MCP) proposal SEP-2549 (created 2026-04-09, Final), a server attaches `ttlMs`, a time-to-live in milliseconds, to results such as `tools/list`. An unexpired TTL is not always a reason to keep using the cached copy. Build these four triggers into the client, noting how strong each rule is. The proposal is a historical record of the accepted design, and the current specification governs.

1. **Listen for relevant notifications (SHOULD).** When a server-push message such as `notifications/tools/list_changed` arrives during an active TTL, the cached response it relates to is invalidated. Re-fetch regardless of the time left.

2. **Watch tool call errors (MAY).** A client is allowed to re-fetch early whenever it has reason to believe the data changed. An unexpected error on a tool call, reporting that the method was not found or that the parameters were invalid, is such a reason.

3. **Handle dead cursors (SHOULD).** Paginated lists include a `nextCursor`, and each page is cached separately. If a cursor turns invalid, for example when the server answers a previously valid cursor with an error, throw away every cached page and fetch the list again from the beginning.

4. **Restart when a consistent snapshot is required (SHOULD).** Pages carry no cross-page consistency guarantee. Data that changes between two page fetches can leave duplicates or gaps in the assembled list. A client that needs a consistent view of the full list re-fetches from the start, without a cursor.

Triggers 1 and 2 concern evidence that the data moved. Triggers 3 and 4 arise only with paginated results.